Having a tool does not mean a sub-agent may use it during a trial forecast. Only the outside tools that the person allowed count: their organization's registry or literature connector, or the task's web search and web fetch, in each case only if the person said their organization permits them for this work. Any extra tool stays unused. In the Clinical Trial Forecast skill from anthropics/life-sciences, the permitted set is quoted in the brief as "Data access the person allowed".